A developer modeled the product behind each Claude session as a closed enum, and his importer throws an error on anything outside the list. It also assumes that a value is always present. A reviewer asks what happens when Anthropic covers another product.

The importer would break. In the Claude Compliance API, `product_surface` on a local session names the product the session ran in, such as `cowork` or `claude_code`, and new values appear as coverage expands. An unrecognized value should be treated as opaque: kept as received, without inferring meaning from its spelling. The field's type is string or null, and `null` signals that the surface was not recorded.

He can store `product_surface` as a nullable string, apply friendly labels only to values he knows, and pass others through unchanged. This holds for `GET /v1/compliance/apps/sessions/local/{local_session_id}` and the list endpoint alike.